Session advisors and the `multiagent_20261001` type are two agent settings to edit before an older self-hosted Claude Managed Agents release is redeployed over 0.20.0. Make both edits while 0.20.0 still runs. Remove the session advisor from every agent that has one, since the old release can't start sessions for those agents. For an agent whose `multiagent` type is `multiagent_20261001`, switch the type to `coordinator`, or else the old release refuses its sessions or drops its subagents. An agent with no subagents has `multiagent` removed instead.